**The `qs` directory in Anthropic's TypeScript SDK: where the code comes from**

The GitHub repository anthropics/anthropic-sdk-typescript contains a directory at `src/internal/qs`. Its README describes the contents in one sentence, calling the code "a vendored version of neoqs". Vendored code is a copy of another project's code kept inside a repository's own file tree.

Three pieces of software form the lineage, each derived from the one before it.

1. The starting point is qs, a query string library hosted at https://github.com/ljharb/qs. A query string is the part of a URL that follows the question mark and carries parameters.
2. The middle link is neoqs, hosted at https://github.com/PuruVJ/neoqs, which is a rewrite of qs in TypeScript.
3. The last link is the vendored version of neoqs that sits in `src/internal/qs` within anthropics/anthropic-sdk-typescript.

The directory name can mislead a reader who is tracing the code's origin. Although the folder is called `qs`, the project vendored there is PuruVJ/neoqs, and ljharb/qs stands one step further back as the library that neoqs rewrote.

Location matters as well. The parent directory, `src/internal`, has a README of its own, which says: "The modules in this directory are not part of this package's public API and will change between releases." Because `src/internal/qs` lives under that directory, the vendored query string code is covered by the same warning.